**Q: I thought the Agent Sandbox controller's own network policy is what limits a Claude Managed Agents sandbox on Kubernetes. Why would I watch the release notes for it?**

The controller's policy is not the one in effect. The `cma-sandboxes` Helm chart turns off the network policy that the Agent Sandbox controller manages and ships its own in its place. That arrangement relies on the controller honouring this setting:

```yaml
networkPolicyManagement: Unmanaged
```

A controller release that stops honouring `networkPolicyManagement: Unmanaged` changes what a sandbox can reach. That is the reason to read the release notes for changes to the controller-managed network policy before moving to a new version, and to upgrade a cluster that serves no sessions first.